**Java and Go services disagree on field names**

*Our Java service and our Go service both read Claude Message Batch results. Copying pause detection from one to the other broke. Is there a mapping?*

The names follow each SDK's casing. For Resumable Messages (beta) batch results:

| API field | Java, PHP | C#, Go |
| --- | --- | --- |
| `stop_details` | `stopDetails` | `StopDetails` |
| `resumption` | `resumption` | `Resumption` |
| `token` | `token` | `Token` |
| `content` | `content` | `Content` |

The logic is identical everywhere. On a `succeeded` result's message, check the stop details for the resumption object. A type of `available` means that the request paused, the token field holds the resumption token, and the content blocks go into the `assistant` message of the follow-up request.